# Self-test: true or false on Idira SWA and Claude Workload Identity Federation

Each statement concerns connecting an Idira Secure Workload Access (SWA) workload to the Claude API through Workload Identity Federation.

**1. A SPIFFE ID and a JWT-SVID are the same thing.**
False. SWA, the SPIFFE implementation in Secrets Manager from Idira (previously named CyberArk), gives the workload a SPIFFE ID. The JWT-SVID, short for SPIFFE Verifiable Identity Document in JWT form, is the short-lived JSON Web Token that carries the ID.

**2. An authenticated request from an internal host confirms that Anthropic can fetch the trust domain's public keys.**
False. The OpenID Connect discovery document at `oidc_discovery_url` should be requested from outside your network and without credentials. Its `issuer` must equal your issuer URL exactly, and the response from `jwks_uri` must have a non-empty `keys`.

**3. In the Claude Console wizard, SWA is connected as Custom OIDC.**
True. On the Workload identity page (`platform.claude.com/keys/workload-identity`), click **Connect workload**, select **New provider**, then **Custom OIDC**.

**4. The wizard is the only way to create the resources.**
False. The wizard creates the federation issuer, federation rule and service account that the workload needs, but the same values can go to the Admin API.

**5. On Kubernetes, the spiffe-helper sidecar should mount the SWA Agent's socket file.**
False. spiffe-helper, which writes the JWT-SVID to a file, should get the directory `/tmp/swa-agent/public` through a `hostPath` volume at the same path. Mounting the directory keeps the mount working when the SWA Agent restarts.